**Entries that start with `//` in the Enterprise Admin Console**

A leading `//` needs attention when an admin moves Claude Code managed settings into the Enterprise Admin Console. Claude Code ignores an entry that starts with `//` if it is under `sandbox` or in `disabledMcpjsonServers`, so the admin removes one slash from each such entry. Deny and ask rules are treated differently: the `//` in those rules is left exactly as it is.